**The three `cmek_key_` errors compared**

`cmek_key_disabled`, `cmek_key_network_blocked` and `cmek_key_unreachable` are the key errors that Claude Platform requests can return after a customer-managed encryption key (CMEK) has been set up.

| Error | Status | Meaning |
| --- | --- | --- |
| `cmek_key_disabled` | 400 | The key management service refused Anthropic's call. |
| `cmek_key_network_blocked` | 400 | Network access controls blocked the request. |
| `cmek_key_unreachable` | 503 | Anthropic couldn't reach the key. |

Retry the request for the 503. Each 400 has a cause that needs fixing.